A university research office rehires seasonal coordinators every autumn. Its identity provider removes and adds accounts in Claude automatically through SCIM provisioning. Hannah, an Owner, wants a departing coordinator to return without the reporting reach he had over last year's labs.

The coordinator is a delegate for smart reports, the Claude Enterprise usage reports that non-admins can run within a saved scope of groups, departments, or cost centers. A user who is removed from the organization can no longer run reports, and their saved scope is usually removed at the same time. SCIM removal calls for an extra step, because the old scope could be kept if the person is added back later.

Hannah should go to **Analytics > Smart reports**, click **Manage access**, and click "✕" (**Remove**) on his row first. The identity provider can remove his account after that.